**Q: I left Claude Code running in a terminal on the server and want to pick it up in Claude Desktop. I didn't get any warning, so can I leave the terminal one open?**

End it first, in the terminal where it ran:

```
/exit
```

When you use `/resume` in Claude Desktop 6.28899.6 or later on Amazon Bedrock, a session saved on a Linux or macOS SSH host continues in the same file. Messages can drop out of a conversation that is open in two places. Claude Desktop warns `This session may be open somewhere else` when it sees another process on the host, but it doesn't always see one, so a missing warning proves nothing.